**Tracing session event requests**

Streaming a session's events through the Sessions API uses `GET /v1/sessions/{session_id}/events/stream`, and OpenTelemetry traces show that request as `anthropic.sessions.events.stream`. The shorter path `/v1/sessions/{session_id}/events` serves two purposes. Listing events with `GET` is recorded as `anthropic.sessions.events.list`, whereas sending events with `POST` is recorded as `anthropic.sessions.events.send`. These names apply to spans from the Claude API as well as to spans from the Anthropic SDK.